**Refused git commands that could rewrite shared branches**

Certain git commands run through Bash can rewrite branches that a worktree shares with your own checkout. Claude Code version 2.1.326, released on November 16, 2026, began refusing some of these commands regardless of the repository. Sessions kept their earlier behavior, because the rule targeted one kind of caller: a subagent isolated in a worktree.